**Why does the fifth sample chat in Anthropic's Claude insurance bot ask those particular four questions before quoting?**

They line up with what the `get_quote` tool needs. In the Python example, that tool's `input_schema` marks five inputs as required:

```python
"required": ["make", "model", "year", "mileage", "driver_age"],
```

When the sample customer requests a car insurance quote, the assistant asks:

```text
1. What is the make and model of your vehicle?
2. What year was it manufactured?
3. Approximately how many miles have you driven?
4. What is the age of the primary driver?
```

Question 1 covers both `make` and `model`, which is how four questions fill five fields. The others supply `year`, `mileage`, and `driver_age`. The reply ends by saying that, once the customer answers, the assistant will use the quoting tool to generate a personalized quote.